On a diagram of outbound paths, a screenwriting-software company marks the Claude API as harmless, since its agent has to reach it anyway. Unfinished scripts sit in the agent's workspace.

That path deserves a second look. A self-hosted Claude Managed Agents (beta) sandbox can send data out through `api.anthropic.com`. Code running there can call the API with a Developer API key of its own, then use features that contact other servers, such as the MCP connector.

The `cma-sandboxes` Helm chart, which runs one sandbox per session on Kubernetes, does not prevent this. It limits which hosts a sandbox can reach, not what the sandbox sends to them. Prevention takes a proxy outside each sandbox that forwards only that session's API calls, with every other route to the API blocked.